When file frames stop carrying file content after file checking was switched off and on again, Inference hooks (Claude Enterprise) is behaving as designed. Disabling the beta file checks disables **Send file content** with them, and that switch doesn't return by itself. The organization's file size limit also doesn't apply while file checks are off. The switch behind this is **Check files**, off by default, which holds each covered file for the AI security server's verdict by sending a file frame. It does not reach every upload.